An organization may want to decide which machines Claude Desktop can run Claude Code on. For users signed in with a Claude account, there are two controls, and they can be used separately or combined. Keeping SSH sessions on approved remote hosts is the job of the `sshHostAllowlist` key. Stopping sessions from running locally on the user's own computer is the job of `disableDesktopLocalSessions`. Each one is a managed settings key that the admin delivers to every user's computer.